**Q: We think an officer breached his duties to our company. What would Anthropic's litigation-legal plugin have me chart for that kind of claim?**

That is a breach of fiduciary duty claim, and the plugin's claim-chart skill has a template with four baseline elements. The first is the existence of a fiduciary relationship. The second is breach of a fiduciary duty, which may be the duty of care, the duty of loyalty, or the duty of good faith. The third is causation. The fourth is damages or, in equity, unjust enrichment / disgorgement. The list is subject to the controlling jurisdiction's law, so confirm it against the applicable pattern jury instruction or statute and record any modifications on the chart's `_elements` sheet.